"Add any other CA that a proxy might still serve" is the step of a Claude Enterprise MCP tunnel leak check that covers what the fingerprint command may not print. The Owner helps. After a failed or unfinished certificate authority (CA) replacement, or a lost CA, the old fingerprint is added from your records if a proxy, including one on an added host, might still serve the old server certificate. After going back to the old CA, the new CA's fingerprint is added if a proxy might still serve a certificate from the new one.